A platform administrator, Hana, maintains a database-cleanup skill for her team's Claude Code setup. She has a check that relates to Claude's tool use in that workflow, and she currently keeps it in a separate note that drifts out of step with the skill.

Claude Code lets the skill define hooks in its own file. The `hooks` field in the YAML frontmatter of `SKILL.md`, the block between the `---` markers at the top, holds hook definitions as a YAML map keyed by event name. Hana would add `hooks` and place her definition under the key for the event, such as `PreToolUse`.

The field is optional, and hooks defined in skills are subject to limits of their own. It is also outside the Agent Skills spec's six fields, so uploading this skill to claude.ai or the Skills API with `hooks` present fails with an error.